**`datetime.now().isoformat()` in a cached system prompt (Claude API)**

A call to `datetime.now().isoformat()` returns a different string every time, so placing it at the top of a system prompt block marked with `cache_control` defeats prompt caching on the Claude API. Prompt caching reuses an already-processed prefix only while that prefix stays unchanged. This Python SDK pattern pays for a fresh cache write on each request and never gets a cache read:

```python
stamped = f"Current adjuster session started: {datetime.now().isoformat()}\n\n" + STABLE_PREFIX
system = [{"type": "text", "text": stamped, "cache_control": {"type": "ephemeral"}}]
```

`STABLE_PREFIX` is the fixed prompt text. To fix the problem, leave the system block byte-stable and send the timestamp in the user turn.